"Zoom for developers" is a Zoom role that qualifies a person to build a Zoom Team Chat integration without being the account owner or an admin. It is enabled under User Management → Roles → Role Settings → Advanced features → Zoom for developers. The `build-zoom-team-chat-app` skill, in the Zoom plugin of Anthropic's knowledge-work-plugins repository, lists this among its system requirements, along with having a Zoom account.